Claude Fable 5 is a legacy model on Claude Platform, Anthropic's developer platform for the Claude API. It was released on June 9, 2026, and requests on the Claude API select it with the model ID `claude-fable-5`. Legacy does not mean withdrawn: developers can still call Claude Fable 5. The current model in the Fable family, however, is Claude Fable 5.2, and Anthropic advises developers who use Claude Fable 5 to consider migrating to that newer model.